An application built on `claude-haiku-4-5-20251001`, `claude-sonnet-4-6`, `claude-opus-4-5-20251101`, `claude-opus-4-6`, `claude-opus-4-7` or `claude-opus-4-8` can call remote Model Context Protocol tools from the Messages API. So can one that uses `claude-haiku-5-5`, `claude-sonnet-5`, `claude-sonnet-5-5`, `claude-sonnet-5-6`, `claude-opus-5`, `claude-opus-5-5` or `claude-opus-5-6`, along with `claude-mythos-preview`, `claude-mythos-5`, `claude-mythos-5-1`, `claude-mythos-5-2`, `claude-fable-5`, `claude-fable-5-1` and `claude-fable-5-2`. Together these are the supported models of Claude Platform's beta MCP connector.